Dainius Kavoliunas, Head of Product for Hostinger Horizons, compared Claude with other models in Anthropic's case study of Hostinger. "Quality-wise, versus other models, we were blown away by the detail and scope of what Claude makes possible from a single API call," he said. The team building Horizons, Hostinger's AI website and app builder, also found that Claude's ability to understand complex, multi-step instructions allowed it to deliver results with near zero technical overhead for users.